**How image limits shape a computer use integration**

The computer use tool gives Claude screenshot, mouse and keyboard control of a desktop that your application runs. In its `computer_toolset_20260801` form, the toolset is declared without display dimensions, so Claude learns the geometry of the screen from the images it receives. Two consequences follow.

The first concerns size. Each screenshot or zoom image placed in a `tool_result` has to be within the model's image size limits at the moment it is sent. The Claude API will not shrink it on your behalf, and an oversized image is rejected with a validation error.

The second concerns coordinates. When Claude asks to click at some `(x, y)`, those numbers are pixels of the full-display screenshot it was given. An application whose screen is larger than the limit therefore resizes every screenshot, remembers the scale factor, and divides Claude's coordinates by that factor before acting. Nothing beyond this resize and rescale is required.

The limits come in two tiers:

| Models | Long edge | Total size |
| --- | --- | --- |
| Claude Opus 4.7 and later, including every model that supports `computer_toolset_20260801` | 2,576 px | 4,784 visual tokens (about 3.75 megapixels) |
| Earlier models | 1,568 px | About 1.15 megapixels |

Visual tokens are counted as `⌈width / 28⌉ × ⌈height / 28⌉`. On the high-resolution tier, the token count is the figure to size against, and the megapixel number is only an approximation of it. A 1920x1080 screenshot, for instance, comes to 69 × 39 = 2,691 visual tokens, which is inside the 4,784 limit.